**Our worker does serve the tool, I triple-checked. Yet the agent's custom tool call sits there with no result and the session shows `idle`. Is this a bug in Managed Agents?**

Check the stop reason before assuming so. In Claude Managed Agents (beta), a session on a self-hosted sandbox sits `idle` with a `requires_action` stop reason when a custom tool call needs your tool confirmation. From the outside that looks like a call that never returns, though the session is waiting on you.

That state has two listed causes for a custom tool call: a pending confirmation, or no worker or client serving the tool. Since you've ruled out the second, look at whether the call is still awaiting your confirmation.